**Taking tools away from the model while a Claude Code skill runs**

An author of a Claude Code skill or slash command may want certain tools to be unavailable to the model for as long as the skill is active. Release 2.1.152 made that possible through a setting placed in the frontmatter of the skill or command. The frontmatter key that removes the tools is `disallowed-tools`.